A Claude Console organization can't break down its cost by claude.ai project or project tag, and it uses the Usage and Cost Analytics API's breakdown by workspace instead. Being a Claude Enterprise organization isn't sufficient alone, since the organization also needs access to project tags. With both in place, it can use grouping by project and grouping by project tag, which are in beta.